**Picking up after a decline inside a Claude API thread**

What should an application do with its thread once a Claude API response returns `stop_reason: "refusal"`? It should start another thread for what follows. A declined summary is the exception to that rule. Applications that want the switch handled for them can rely on the SDK's thread helper, which performs it automatically as part of its support for message threads.